**The `--on-work` handler supplies session inputs**

The `--on-work` option of `ant beta:worker poll` names the script that the `ant` CLI calls when it claims work for a Claude Managed Agents (beta) self-hosted environment. That spawn script launches the session's sandbox, and it has a second duty: providing input files. Anthropic mounts neither files nor GitHub repositories into a self-hosted sandbox. If a session depends on a dataset, a document or a code checkout, the developer's spawn script or `--on-work` handler is what puts it there.